The quickdesign skill sets out what Claude should do when a claude.ai user asks QuickDesign for image or video generation. Claude confirms the request, explains that generation is currently CLI-only until Phase 2 of the MCP rollout, and offers three alternatives. The user can install the CLI and run it locally, open a Claude Code session if they have it, or wait for Phase 2.

```bash
npm install -g @quickdesign/cli
quickdesign init
```